Tactiq, a plugin in the Claude marketplace, treats meetings as context for Claude, according to its listing. A user can ask what was decided, who they spoke with, or what has come up across any call. The listing sums up the scope with the phrase "Your entire meeting history, answerable." Those meetings can come from Google Meet, Zoom or Microsoft Teams.